A puzzle studio's escape-room host agent remembers the solutions to each room. The studio is about to give playtesters' tooling a ready-made access policy and wants to know whether that tooling could read the spoilers.

It could, under several managed policies. On Claude Platform on AWS those notes sit in a memory store, and the AWS IAM action `GetMemoryStore` covers contents and history along with metadata:

```text
GET /v1/memory_stores/{id}
GET /v1/memory_stores/{id}/memories
GET /v1/memory_stores/{id}/memories/{id}
GET /v1/memory_stores/{id}/memory_versions
GET /v1/memory_stores/{id}/memory_versions/{id}
```

`AnthropicReadOnlyAccess`, `AnthropicInferenceAccess` and `AnthropicLimitedAccess` all include `GetMemoryStore` through their `Get*` wildcards. Attaching any of the three lets the tooling read every memory and the version history, so the studio needs a role that is not allowed this action.